Marcus moved into sales from hospitality and has no finance background. The company descriptions he finds in data services read like legal filings, and he loses the thread by the second sentence.

The Sales / Business Development tear sheet in the partner-built S&P Global plugin (anthropics/financial-services on GitHub) is written with readers like him in mind. Its reference file calls the Company Overview the most important section, the one that should send a rep into a meeting with a solid grasp of the prospect. It tells Claude not to paste the Capital IQ (CIQ) company summary, because that text reads like an SEC filing and will lose a non-finance audience.

Claude is told to rewrite it as 3-5 sentences of plain prose covering what the company does, who its customers are, how it makes money, where it operates, and what makes it distinctive.